Elicit, the Claude marketplace plugin for searching and analyzing scientific papers, provides five tools. Its listing names them as follows:

- `search_papers`
- `search_trials`
- `create_report`
- `list_reports`
- `get_report`

Two of the tool names begin with `search_`, and the remaining three refer to reports.